**Q: I'm planning attendance tracking and automatic downloads of Zoom recordings. I think REST API plus webhooks is the recommended route. Is it?**

It is. The partner-built Zoom plugin for Claude, in its guide "Retrieve Meeting Details and Subscribe to Events", recommends the REST API + webhooks pattern, which delivers events to your server over HTTP, for both of those jobs. Its full list of uses for the pattern is backend processing of meeting lifecycle events, attendance tracking, post-meeting workflows, recording download automation, and standard event-driven architectures. The plugin skills involved are `zoom-rest-api` followed by `webhooks`.